**Giving a Claude Desktop group extra plugin marketplaces**

Suppose one group in a Claude Desktop deployment should keep the organization's plugin marketplaces and gain a few of its own. Listing the extras under `plugins.marketplaces` in that group's `config` isn't enough, because the group's list overrides the organization-wide one by default. To combine the two lists, include this optional field in the group's entry under `group_settings` in the Admin API's `desktop_config` document:

```json
"adds": ["plugins.marketplaces"]
```